The Claude Cookbook zoom tool, which gives Claude magnified crops of image regions, raised mean cost per question on Chartography, Surge AI's chart-reading benchmark. At public API prices, claude-fable-5 went from 0.08 without the tool to 0.95 with it. For claude-sonnet-5, at its introductory price, the figure went from 0.02 to 0.64. These costs were measured on 2026-07-19 as the mean of a 30-question usage sample, with the cost of the model judge excluded.